A designer wants to click through a practice shop in his own browser and have a colleague see identical screens on hers. The tinyshop sample in Anthropic's claude-cookbooks repository allows this with one command, given in its `RULES.md`:

```
python -m tinyshop.web --port 8000
```

The command serves one page on 127.0.0.1, the address of the local machine, so each of them runs it separately. The page comes with the same demo data every time, which means both start from matching content.

If he watches the requests that the page makes, he will see two things that `RULES.md` describes. The page calls the shop's API as JSON, and it says who is signed in with the `X-User` header.